**"Add Complementary Approaches"**

"Add Complementary Approaches" is the fifth mitigation strategy in the risk assessment skill of Anthropic's Bio-Research plugin. It asks whether a parallel approach can be added that de-risks a project's main assumption. The skill's example adds spatial transcriptomics to single-cell RNA sequencing (scRNA-seq). According to the skill, this addition provides biogeographic context and validates cell type existence earlier.